Asked to draft ground rules before colleagues try an AI agent on shared files, a program manager wants a real company's list to start from.

Thomson Reuters offers one. CTO Joel Hron told Anthropic in a Q&A that the company approached Cowork, Anthropic's product for letting Claude complete tasks on local files, the way it approaches any significant capability: structured evaluation, limited rollout and clear governance expectations. Its guardrails are least-privilege access through approved connectors, so the tool reaches only what it needs through sanctioned links to other systems; strong data handling standards; and human validation for consequential outputs. Thomson Reuters also keeps an active partnership with Anthropic, providing enterprise feedback and collaborating on readiness for environments like its own. Hron summed it up: "Governance is not an afterthought. It is part of adoption."